**Choosing between a shell pipeline, `ant apply` and Claude Code**

Three ways of working with Claude API resources all rest on the `ant` CLI. The nature of the job suggests which one to use.

**The job is a fixed sequence of commands.** Write a pipeline. The CLI is built to compose with standard shell tooling: add `--transform id --raw-output` to a list command and it emits bare IDs, one to a line, ready for `head` or `xargs`. To inspect the versions of the first Claude Managed Agents agent in the list, hold its ID in a variable and pass it on:

```bash
FIRST_AGENT=$(ant beta:agents list --transform id --raw-output | head -1)

ant beta:agents:versions list --agent-id "$FIRST_AGENT" --format jsonl
```

To run the same follow-up for each listed ID, feed the lines to `xargs`:

```bash
ant beta:agents list --transform id --raw-output \
  | xargs -I{} ant beta:agents:versions list --agent-id {} --format jsonl
```

**The job is to track definitions over time.** Use `ant apply`. It lets agents, environments and other Claude Managed Agents resources live as files in your repository, under version control.

**The job is easier to describe than to script.** Hand it to Claude Code. The precondition is a CLI that is installed and authenticated. Claude Code then executes `ant` commands, parses the structured output that comes back and works from the results, with no custom integration code. Suitable requests include "Upload every PDF in `./reports` to the Files API and print the resulting IDs" and a request to pull one session's events and say where the agent got stuck.